**Q: Can I get a Swift struct back from Claude instead of parsing text myself? I'm on the Claude for Foundation Models package.**

Yes, through structured output. In Claude for Foundation Models (beta, targeting the OS 27 betas), annotate your type with `@Generable`, describe its properties with `@Guide(description:)`, and request the type with `generating:`. The model returns a value of that type in `response.content`.

```swift
@Generable
struct Trip {
  @Guide(description: "Destination city") var destination: String
  @Guide(description: "Length in days") var days: Int
}

let response = try await session.respond(to: "Plan a trip to Tokyo.", generating: Trip.self)
print(response.content.destination)
```

The model's capabilities must include structured output. All compiled-in `ClaudeModel` constants, such as `.sonnet5` and `.opus5_5`, include it.